SEP-2243 (created 2026-02-04), the MCP proposal that copies JSON-RPC request fields into HTTP headers on the Streamable HTTP transport, names security products that support header-based processing. For authorization it lists Kong, Tyk, AWS API Gateway, Google Cloud Apigee, Azure API Gateway, NGINX, Apache APISIX and Istio/Envoy. For web application firewalls (WAFs) it lists Cloudflare WAF, AWS WAF, Azure WAF, F5 Advanced WAF, FortiWeb, Imperva WAF, Barracuda WAF, ModSecurity, Akamai and Wallarm. The SEP is Final and preserved as a historical record that does not reflect later protocol changes.